**Why to restart after each status line fix**

After correcting a folder permission, a script error, or a configuration value for the status line in Claude Desktop on third-party (3P), restart the app before checking the result. The status line is text that an installed program prints above the message box. The restart matters because a failure of a kind that was already recorded may not be written again: Claude Desktop logs only some failures of the same kind in the `sessionStatusLine` entries of `main.log`.